**Q: We're a Java and Go shop with a bit of Ruby. Last time I looked, Anthropic's SDKs for those languages were alpha or beta. Has that changed?**

All three Claude API SDKs reached a first stable release in spring 2025.

- **Java SDK:** it moved from beta to its first stable release on March 31, 2025.
- **Ruby SDK:** it launched in beta on April 9, 2025, and became stable on May 21, 2025.
- **Go SDK:** it went from alpha to beta on March 31, 2025, and became stable on May 22, 2025.

The code lives on GitHub under the `anthropics` organization, in the `anthropic-sdk-java`, `anthropic-sdk-ruby` and `anthropic-sdk-go` repositories.